**Props of the `Raster` element**

`Raster`, the terminal-only grid element for Claude Code mods, takes a `key`, a size given by `columns` and `rows`, and `cells`. The `cells` prop is one base64 string holding every cell of the grid. Inside it, a cell is three numbers in order: the code point of the character, the character's color, and the background color. Every character used has to be one cell wide.

```javascript
// packed is the base64 string of all six cells
Raster({ key: 'grid', columns: 3, rows: 2, cells: packed })
```